**My plan was to start pasting my research into Claude and figure it out as I go. Anything I should do first?**

Two things, according to Claude Academy's AI Fluency for Scientists (beta). Before handing an AI your work, make a plan for how you will collaborate with it, and decide which data you feel comfortable sharing. The course's opening section, Lay the groundwork, ends with you having rules for what you want to share.

Then give the AI context. The course points out that AIs tend to answer generically unless they know about your work, and its second section shows what an AI needs to know and how to make that context persist between sessions.